Every check passed, and now Arjun's manager wants to know whether the gym chain's Voiceflow membership assistant is ready. Arjun handles quality assurance, and he knows that a handful of passing checks doesn't show that every kind of member question works. He also hasn't written down what a good answer looks like.

The Voiceflow plugin for Claude has a skill for this work, `voiceflow-evaluations`. It is for creating or running Voiceflow saved tests and evaluations and for defining quality criteria. It is also meant, as the plugin's listing on claude.com puts it, to "interpret test results without overstating coverage."

Arjun can use it in that spirit. He can define quality criteria with Claude, create saved tests and run them. He can then ask what the results show, since the skill calls for interpreting them without overstating coverage.